**Q: Is the Archera connector for Claude read-only, or can it act on a plan?**

It can act. According to Archera's Claude marketplace listing, the connector lets you build, compare, edit and apply commitment plans for your cloud commitments on AWS, Azure and Google Cloud. Four plan types are named: Recommended, Balanced, High Savings and Agent-Built. Beyond plans, the connector lets you model renewals and exchanges. The tool list reflects the ability to act, since it includes both `apply_commitment_plan` and `apply_exchange_recommendations`.